**Filling in headers in a workflow tool**

Yusuf runs people operations at a manufacturing company and automates chores in a low-code workflow tool. He is adding a step that relabels a permission group in the company's Claude Enterprise organization, and the step's form has blank boxes for credentials and body format.

The step calls the Claude API's beta Update RBAC Group endpoint, `POST /v1/organizations/rbac_groups/{rbac_group_id}`, which renames an RBAC (role-based access control) Group. Anthropic's curl example authenticates with a bearer header and declares a JSON body:

```
Authorization: Bearer $ANTHROPIC_API_KEY
Content-Type: application/json
```

Yusuf enters both headers, substituting his API key for `$ANTHROPIC_API_KEY`, and sets the body to JSON such as `{"name": "Engineering"}`. The example also sends the optional header `anthropic-version: 2026-10-21`. His step will work only in a Claude Enterprise organization, and it cannot change groups provisioned by an identity provider (source type `"scim"`).